Overnight, an agent translates product manuals for a power-tool maker. The backend is a set of short-lived functions that cannot keep a connection open for hours, yet it must react when a translation run changes state.

Webhooks in Claude Managed Agents reverse the direction of the call: Anthropic POSTs session state transitions to an HTTPS endpoint that the developer owns. Setting this up involves three details.

First, the webhook is registered in the Console. Second, payloads are thin and contain IDs only, so the handler will not find the translated text in the request body. It can read the session's events from `GET /v1/sessions/{id}/events` when it needs the detail. Third, payloads are HMAC-signed, which gives the handler a signature for checking that a request really came from Anthropic.